An analyst who wants Claude to help with financial modeling, equity research, investment banking, or private equity work can extend Cowork with plugins built for those workflows. Cowork is a mode of the Claude Desktop app, and the plugins that add these capabilities are open source and can be used in Claude Code as well. The set is known as the financial services plugins. Any financial analysis that the AI generates needs review by a qualified professional before decisions rest on it.